**Q: Is there a website for Claude Code plugins? I'd like to see how widely used something is before I bother opening a terminal.**

There is: Claude Marketplace, at claude.com/marketplace/plugins. It lets you search the full plugin catalog on the web, and it shows install counts, which gives you the usage figure you're after. It also marks some plugins **Anthropic verified**. Only some carry that mark, so don't expect it on every listing. Once you've picked a plugin from the official marketplace, install it in a Claude Code session with the marketplace name after `@`, as in `/plugin install commit-commands@claude-plugins-official`.